Jetpost, a plugin for Claude, can turn a conversation into what its marketplace listing calls a "clean, formatted doc." Such a doc can contain tables, checklists and collapsible sections. After it is made, the user has two ways to bring others in: share it with a link, or invite people to comment on it. The listing files this capability under "Share notes and docs."